**Reading your organization's Messages API rate limits**

To find out programmatically which Messages API rate limits apply to your organization, send a GET request to the path `/v1/organizations/rate_limits`. A script that wants the configured requests-per-minute figure for a model family, for instance, can read it from this response. The Claude API operation behind the path is named List Organization Rate Limits.

```
GET /v1/organizations/rate_limits
```